**Finding installed plugins and marketplaces on disk in Claude Code**

The record of which plugins Claude Code has installed is `installed_plugins.json`, and it shares a directory with the marketplace clones, the installed plugin versions, and each plugin's data. Management of all these goes through `claude plugin` commands. A plugin that arrives by sync from a claude.ai account is downloaded to the `synced/` subdirectory. The parent directory for everything listed here is `~/.claude/plugins`.